After a developer at a community-theatre ticketing and rehearsal app gave the stage-manager assistant a props-lookup tool for tech week, it could look up props and do nothing else. Its usual tools were gone for that session.

The session was created on Claude Managed Agents with `agent_with_overrides`, which adjusts an agent's configuration for one session. A value supplied there replaces the agent's value in full and is never merged with it. A `tools` override naming only the new tool gives the session only that tool. The override must list the complete set, as in this Python call:

```python
session = client.beta.sessions.create(
    agent={
        "type": "agent_with_overrides",
        "id": agent.id,
        "tools": usual_tools + [props_tool],
    },
    environment_id=environment_id,
)
```

`usual_tools` holds the agent's existing tool definitions and `props_tool` the addition. Full replacement applies equally to `model`, `system`, `mcp_servers` and `skills` values.